An API key in the Claude Code workspace depends on the membership of the person who created it. Once that user has left the organization or the Claude Code workspace, a request to the Claude API's Create a Message endpoint made with the key is refused with HTTP status 400. The error code that reports this situation is `claude_code_key_creator_not_member`.